**Finding out whether a Mac already carries a Claude Code policy**

Tomás took over a design studio's Macs from a contractor who left no notes. The studio uses Claude Desktop on third-party (3P), and a guide has Tomás add one key to Claude Code's administrator policy. He looked where Claude Desktop keeps its policy, and that told him nothing about Claude Code.

Claude Code managed settings, the administrator policy for Claude Code, have their own locations, which differ from Claude Desktop's. On macOS, Tomás checks two of them before adding the key:

- the file `/Library/Application Support/ClaudeCode/managed-settings.json`
- a configuration profile for Claude Code

Files in a `managed-settings.d` folder in the same directory as that file count too. The result decides his next step. Existing settings receive the key with `parentSettingsBehavior` left as it is, while a Mac's first settings also need `parentSettingsBehavior` set to `"merge"`.